**Legal work is complicated, so I assume GC AI runs everything on Claude Opus?**

No. GC AI, a platform for in-house legal teams, uses Claude Sonnet as its primary model for customer-facing workflows, chosen for its balance of performance, speed, and cost. Claude Opus is held in reserve for more complex reasoning tasks. Co-founder and CEO Cecilia Ziniti explained the choice in Anthropic's case study: "Sonnet performed well on tasks that required clear explanations and structured reasoning." She added that this made it easier to integrate into legal workflows in which lawyers review the output, verify the reasoning, and refine the answer before sharing or acting on it internally.